**Is there a written spec for the EFS storage bucket somewhere? We provision AWS through an internal system and need something to translate.**

The CloudFormation template serves as that spec, even though you won't deploy it. For Enterprise Frontier Safeguards (EFS, in beta) customer-owned storage on Amazon S3, open the **Connect storage** dialog in the Claude Console and go to the **Create in AWS** step. Select **CloudFormation** to download the template. Then switch to **Your own tooling** and write down the external ID and the role ARNs shown there.

Carry every setting from the template into your system, including the bucket's lifecycle rules, its S3 Inventory configurations, and its bucket policy. **Test setup**, the dialog's verification step, checks parts of what you built against that template.